After sending each user manual off for Claude to use, an appliance repair app needs to add a row to its own database: a handle for later questions, how large the document is, and when it stops being usable. The developer has been measuring sizes and calculating dates by hand.

All three values come back from the upload itself. In the Python SDK for the Claude Files API (version 0.124.0 or later, no beta header), `client.files.upload()` returns an object with `id`, `size_bytes` and `expires_at`:

```python
import anthropic
from pathlib import Path

client = anthropic.Anthropic()
uploaded = client.files.upload(file=Path("dishwasher.pdf"))
row = (uploaded.id, uploaded.size_bytes, uploaded.expires_at)
```

`id` is the value that Messages API content blocks use as `file_id`. `size_bytes` gives the file's size in bytes. `expires_at` holds the expiry time and is `None` when no expiry was set, as in this upload, so the database column has to allow an empty value.